**Q: Could someone show a complete TypeScript call that asks Claude about an already uploaded report? I can't tell whether the title and citations settings go inside `source`.**

They go beside `source`, directly on the document block. Here `uploaded` is the result of a Files API upload through `client.files.upload`:

```typescript
const response = await client.messages.create({
  model: "claude-opus-5-6",
  max_tokens: 16000,
  messages: [
    {
      role: "user",
      content: [
        { type: "text", text: "Summarize the key findings in this report." },
        {
          type: "document",
          source: { type: "file", file_id: uploaded.id },
          title: "Q4 Report",
          citations: { enabled: true },
        },
      ],
    },
  ],
});
```

`source` holds just `type: "file"` and `file_id` here. No beta header is required, and the file's content is billed as input tokens.